Hannah's chat bot lets her operations team detach workspaces from a tracing backend, and she wants it to post which workspace left which backend. At present it just echoes the values the user typed, and she would prefer to report what the server confirmed.

The Claude API's beta Remove a Telemetry Destination Workspace endpoint, `DELETE /v1/organizations/telemetry_destinations/{destination_id}/workspaces/{workspace_id}`, returns a `BetaDeletedTelemetryDestinationWorkspace` object confirming that the workspace was removed from the destination's list. A telemetry destination is the receiver of workspace spans. The 200 response has this shape:

```json
{
  "telemetry_destination_id": "telemetry_destination_id",
  "type": "telemetry_destination_workspace_deleted",
  "workspace_id": "workspace_id"
}
```

Hannah checks that `type` equals `"telemetry_destination_workspace_deleted"`, then builds the message from `workspace_id` and `telemetry_destination_id`. The destination field is named `telemetry_destination_id` in the response, unlike the `destination_id` path parameter.